**Decision Guide: The Criteria Behind Copy.ai's Use of Claude**

A company selecting a model for marketing content can examine what mattered to Copy.ai, a go-to-market AI platform that was using the Claude 3 model family when Anthropic published its case study on the company.

**Can the model do more than generate text?** According to the case study, Copy.ai chose Anthropic because Claude could go beyond simple text generation to complex cognitive tasks suited to marketing and content creation, where creativity and brand consistency matter.

**Is client information safe?** Co-founder Chris Lu said, "Security and responsible AI were first and foremost when we chose AI technology." His reason was that clients place tremendous trust in Copy.ai by putting their brand information into its systems. He added that Claude's features had consistently exceeded expectations.

**Will marketers trust the output?** Chief Marketing Officer Kyle Coleman called quality and creativity critical and said marketers need confidence in what is generated. In his view, Claude helped Copy.ai deliver more human-like, creative content.

**How much rework follows?** The case study stated that Claude's content minimized the need for extensive editing and revisions. It also described Claude models as adept at uncovering creative angles that humans may overlook and at maintaining brand consistency.

**Does the content stay on brand and support its claims?** Copy.ai uses Claude to hold a consistent brand voice across content types and authors. It also uses Claude for research and fact-checking, which brings in relevant statistics and facts to substantiate claims.